**Comparing the nested attributes of `anthropic_telemetry_destination`: `traces`, `workspaces` and `state`**

The `anthropic_telemetry_destination` data source in the Anthropic Terraform provider (public beta) describes an OpenTelemetry destination, an OTLP/HTTP endpoint that belongs to an organization and receives spans. Three of its read-only attributes differ in what their schemas contain at the lowest level.

| Attribute | What it reports | What is nested inside | Fields at the lowest level |
|---|---|---|---|
| `traces` | The destination's settings for the traces it receives | `content_mode`, `enabled`, `endpoint_url`, `max_content_bytes` | Typed values: String, Boolean, String and Number, in that order |
| `workspaces` | Which of the organization's workspaces the destination covers | `all`, `exclude`, `include` | None listed under any of the three |
| `state` | Whether the destination receives deliveries | `disabled`, `enabled` | None listed under `state.enabled` or under the four disable reasons |

Of the three, `traces` is the one that ends in plain typed values. The three attributes inside `workspaces` are read-only, and the schema shows each of them with no fields beneath it. The same is true of the four reasons under `state.disabled.reason`, which are `caller`, `invalid_address`, `redirect` and `sustained_failure`.

The name `enabled` appears in two places with different types. Under `state`, it is a nested attribute for which the schema lists no fields. Under `traces`, it is a Boolean that says whether the destination receives traces, and a destination whose `traces.enabled` is false still keeps the rest of its settings.